Fork subagents in Claude Code received an improvement in version 2.1.307 for the case where several of them are launched together. Each fork is now told which of the launches is its own. According to Anthropic's changelog for the release, the result is that forks are "much less likely to try to start each other's work."